A developer building a travel itinerary planner opens the event log of a session and finds three hotel lookups and a weather check, but nothing that shows what tied them together. She wonders whether her logger is dropping an event type.

The logger is fine. Her Claude Managed Agents session was created with async tools, the setting that lets the agent keep working and answer messages while tool calls run. In such a session the agent writes scripts that call its tools, and Anthropic's servers execute those scripts. The scripts never appear in any event. What does appear is each tool call that runs, with its usual events, such as `agent.custom_tool_use` for a custom tool. She should build her activity view from those per-call events. The setting itself is chosen at creation, shown here in Python:

```python
session = client.beta.sessions.create(
    agent=AGENT_ID,
    environment_id=ENVIRONMENT_ID,
    async_tools={"type": "enabled"},
)
```